A travel planning agent mixes two kinds of tools in its Messages API requests. One is a hotel inventory function that runs in the developer's own backend, and another is a tool executed on the server side of Claude Platform. A single hand-written cycle sends requests, runs calls and returns results. The team is moving to Claude Opus 5.6.

That cycle is the tool loop, and the two kinds are client tools and server tools. When an application uses both, the Claude Opus 5.6 migration checklist says to check the tool loop. The condition is the mix of tool kinds, and the starting model makes no difference: earlier Opus models and Claude Sonnet 5 or later are all covered.

The travel team can exercise conversations that involve both kinds on `claude-opus-5-6` in a development environment before switching production traffic.